Three analysts at a logistics firm hit their spending ceilings in Claude Code on the same afternoon, and each wants to know when work can resume. The firm connects through a Claude apps gateway whose operator sets spend caps, and the ending of the gateway's `spend limit reached` message gives each answer.

Amara's message includes a time, `resets Nov 30, 4pm (America/Los_Angeles)`, so she waits until then. Jin's message gives only a date, `resets Dec 1`, which means waiting until 00:00 UTC on December 1. Leo's message shows neither a time nor a date. That has two possible causes: his cap is $0, or the gateway runs a version earlier than v2.1.225. With no reset to go by, Leo should ask the gateway operator to raise his cap.